# Annotated Line: The Beta Header in Claude Managed Agents

One line of HTTP appears on every call to Claude Managed Agents, Anthropic's pre-built agent harness that runs in managed infrastructure and is currently in beta:

```http
anthropic-beta: managed-agents-2026-04-01
```

**The name, `anthropic-beta`.** A beta header gives a request access to experimental features before they become part of the standard API. Managed Agents expects one on each request to its endpoints.

**The value, `managed-agents-2026-04-01`.** This is the default for raw HTTP callers. It yields to one thing: when the documentation page for the particular feature being called gives other header instructions, those instructions apply.

**Who types it.** Only developers who build HTTP requests by hand need to. The SDK attaches the header automatically, and the `ant` CLI does the same, so code written with either tool can omit the line.

**What travels with it.** The header does not replace authentication. A developer also needs credentials, and two kinds qualify: those for the Claude API, or those for a cloud platform that offers Managed Agents.

**What it does not change.** Sending the header has no bearing on data handling status. Three endpoints are covered by the Managed Agents status:

- `/v1/agents`
- `/v1/sessions`
- `/v1/environments`

All three are ineligible for HIPAA. They are also ineligible for Zero Data Retention (ZDR), apart from self-hosted Managed Agents under Legacy ZDR.